**Q: Which built-in tool finds files by name pattern, and where does it look if no folder is given?**

That is the `Glob` tool in the Python Agent SDK. Its required input is `pattern`, a string holding the glob pattern that files are matched against. The optional `path` names the directory to search, and when it is left out the search runs in the current working directory.

```python
{"pattern": "*.py", "path": "/home/dev/project"}
```

In the output, `filenames` lists the matching paths and `durationMs` gives the time the search took in milliseconds. `numFiles` is the number of paths returned after any truncation, so it describes the list you received and not necessarily every file that matched.